Clear it or summarize it? That choice determines which Claude API feature manages old material in a long conversation. Turning the older turns into a server-written summary is the work of compaction, whose on-demand and token-threshold kinds are both in beta. Getting rid of old thinking blocks or old tool results by rule, without summarizing them, calls for context editing.